**Archiving a memory store is a separate request from deleting it**

When a memory store should be archived, the request is a POST to the store's URL with /archive appended, and the result is a `BetaManagedAgentsMemoryStore`. When it should be deleted, the request is a DELETE on the store's own URL, and the result has a different type, `BetaManagedAgentsDeletedMemoryStore`. The Anthropic TypeScript SDK names these beta calls `client.beta.memoryStores.archive` and `client.beta.memoryStores.delete`. Here `client` means the SDK client and `params` the request parameters.

```ts
// POST /v1/memory_stores/{memory_store_id}/archive
client.beta.memoryStores.archive(memoryStoreID, { ...params });
// DELETE /v1/memory_stores/{memory_store_id}
client.beta.memoryStores.delete(memoryStoreID, { ...params });
```